**Polling in Zoom's Device Flow**

*Building a Zoom TV app. I assume it has to keep asking whether the user has approved yet, about every five seconds. Correct?*

Correct. Device Flow is Zoom's OAuth flow for devices without browsers, and the Zoom plugin's zoom-oauth skill says it requires polling. Take the interval from what `/devicecode` returns; it is usually 5 seconds, but the returned value is the one to follow. The skill also lists three responses that your polling loop has to handle:

- `authorization_pending`
- `slow_down`
- `expired_token`

A complete polling implementation is in the skill's `examples/device-flow.md`.